**New to this: how do `enforcement_status` and `enforcement_actions` relate on a Claude API user profile?**

The first summarizes the second. `enforcement_actions` lists the profile's open actions, each with a `type` (`restriction` or `ban`), an `id`, a `reason`, an `opened_at` time, and `expires_at`, which is a time or `null`.

`enforcement_status` reduces that list to one value:

- `banned` while a ban is open
- `restricted` while any other action is open
- `unrestricted` when no action is open

If your code meets a value outside these three, handle it as `restricted`.

Both fields are left out when the request's `anthropic-beta` header has `user-profiles-2026-09-04` or an earlier user profiles beta.